Identical behavior across every supported model is useful when one integration sends sandbox work to several Claude models. If that work consists of shell commands and file handling, with no need for programmatic tool calling or persistent REPL state, the oldest of the three current code execution versions covers it. That version is `code_execution_20250825`, shown here in a Python SDK call to Claude Opus 5.6:

```python
client = anthropic.Anthropic()

response = client.messages.create(
    model="claude-opus-5-6",
    max_tokens=4096,
    messages=[{"role": "user", "content": "Use the code execution tool to find the median of [4, 9, 15]"}],
    tools=[{"type": "code_execution_20250825", "name": "code_execution"}],
)
```